Two thousand knitting patterns went through the Claude Batches API so that a craft marketplace could store yarn weight and needle size as JSON. Every result was marked `succeeded`, yet a handful of listings have no data. The developer's only safeguard was handling API errors.

That safeguard misses one case. With structured outputs (`output_config.format`) on Claude Opus 5.6 or Claude Sonnet 5.6, output that never matches the schema comes back as a billed 200 with `stop_reason: "schema_enforcement_failed"`. A batch reports that request as `succeeded`. Outside batches, the Claude SDKs neither raise an API error for it nor retry it.

The marketplace's code therefore has to inspect `stop_reason` on every response, batch results included, and discard the ones that failed schema enforcement. Resending such a request can succeed, but the code must do so itself. Amazon Bedrock differs, returning a 400 or a stream `error` event.